After each rollback, Yuki's chat bot at a software company posts a bare "done". Colleagues want it to say which tool changed, which build is now live, and whether a newer one is waiting.

The information is in the response to the Update Plugin endpoint of the Claude Plugins API, `POST /v1/organizations/plugins/{plugin_id}`, available to Claude Enterprise organizations without HIPAA readiness enabled. A successful request returns HTTP 200 with the Plugin object. Its fields include `id`, `name`, `display_name`, `components`, `content_scan`, `latest_version_id`, `served_version_id`, `served_version_pinned`, `marketplace_id` and `owner`. An excerpt:

```json
{
  "display_name": "Code Review Helper",
  "latest_version_id": "pluginver_01KaZmQpRsTuVwXyZ2b4c6d8",
  "served_version_id": "pluginver_01K9wPcHd4Rm2Tx8Vq6Ln3Sb",
  "served_version_pinned": true
}
```

The bot can print `display_name` with both version IDs and mention the pin, which cannot currently be undone.